Grain prices and silo levels at a farming cooperative sit in an in-house app that Claude reaches through containers on two Linux machines. A volunteer admin knows the stored identifier is wrong but can't tell which file or machine to change.

On a Docker Compose install of a Claude Enterprise MCP tunnel, both settings are in `.env` on the first host: `TUNNEL_DOMAIN` holds the domain and `TUNNEL_ID` holds the ID. The admin gets the right value from an Owner, who reads it on the correct tunnel's page, then edits `TUNNEL_ID` in the first host's file. Nothing is deployed yet, since credentials for the correct tunnel may have to come first.

The correction commands run from the install's deployment directory unless a step names another place. For a research preview tunnel, all of this requires release 3.0.0 or later.